**Design note: staying in control of a Claude Code watch**

A watch is the follow-up work that Claude does on a pull request after `/ship`'s review, or after you type `/steward` on one that is already open. It acts from your session, under limits of its own, and your session's settings decide how much of it you see in advance.

**Actions can come before your review.** When auto mode is on, or when your rules or the sandbox allow a command, Claude may push commits or reply to a reviewer without your having seen the result. A watch works that way under those conditions. If you want a say beforehand, ask Claude to check with you first.

**Gaps are reported.** Claude Code tells you when a setting lets some commands past the watch's limits. The notice starts `In this session there's a way around` and goes on with `my limits`, `these limits`, or `the watch's limits`, and the text after it identifies the setting, which might be a rule, a hook, a plugin, or the sandbox. Inspect your rules in your settings files or, in a terminal session, with `/permissions`.

**A watched session stays in the foreground.** Claude Code declines to background a session while a watch is on. An attempt with `←` or `/background` produces `A watch is on`, `The watch's limits still hold`, or `/ship is still starting`, with a matching form for `/steward`. The message names the step to take before the move.

**One command serves both situations.**

```text
/steward stop
```

It ends the watch. Use it while you think over a reported gap, or when the background message names it as the step to take first.